**IPv6 ranges in the egress gateway's internal list**

A telecom company's network-diagnostics agents run on Kubernetes with self-hosted Claude Managed Agents 0.17.0. Long ago, an engineer listed the cluster's internal address ranges, both IPv4 and IPv6, in the settings for the egress gateway, the component that sandbox traffic can go out through. Now the team is preparing values files for 0.20.0.

That list is `egress.gateway.internalCIDRs`, and it needs two actions in any upgrade from 0.17.0 or earlier. The first is an edit: remove every IPv6 entry, because the new chart won't accept them.

The second is a test. The team confirms that the egress gateway can reach three destinations without relying on the list: the Kubernetes API, DNS, and their own Managed Agents server. Both actions apply to Kubernetes deployments that set this value.